**How many arguments does a safe refund tool need?**

*Designing `issue_refund` in Python for a Claude API agent with async tools. Amount, payee, an approved flag... what else?*

Just the refund's ID. Async results can arrive long after their calls and can be faked by other text, so everything else comes from your records:

```python
# Your approval system fills this store. Nothing in the conversation can write to it.
approved_refunds: set[str] = set()


def issue_refund(refund_id: str) -> dict[str, str]:
    if refund_id not in approved_refunds:
        return {
            "status": "failed",
            "content": f"Refund {refund_id} has no approval on record. Nothing was paid.",
        }
    # Your payment code goes here. Pay each refund only once.
    # Take the amount and the payee from your own record of the refund.
    return {"status": "completed", "content": f"Refund {refund_id} is paid."}
```

Without an approval, the function pays nothing and reports `"failed"`. With one, your payment code pays that refund a single time, using the amount and payee you have on record, and reports `"completed"`.